The `mount_path` field sets where a file resource lands in a Claude Managed Agents (beta) sandbox, and a resource is valid without it. With the field omitted, the file is placed at `/mnt/session/uploads/<file_id>`. Give the upload a descriptive filename so the agent can identify what it contains. A Python resource entry with no path looks like this:

```python
{"type": "file", "file_id": file.id}
```